**Q: Two annoyances in Claude Code: I paste the same review checklist into chat every day, and Claude can't reach our issue tracker. One fix or two?**

Two, since these are different problems. For the checklist, write a skill. A skill is a Markdown `SKILL.md` file of instructions that Claude reads, and it changes what Claude knows and does. Repeatedly pasting the same instructions is the sign that you want one.

For the issue tracker, use an MCP server. That's an external process or service, written in any language, that changes which tools Claude has, and it's the pick whenever Claude needs to reach an external system. Neither one draws in the Claude Code interface. You can package both in a single plugin if you want them together.